**Is `defer_loading` one of the thinking settings?** *I keep seeing it next to preserved-thinking material and can't find it among the thinking options.*

It belongs to a different feature. On the Claude Platform, `defer_loading` is covered by the tool search tool, along with searching for tools, so that is the feature to study.

It turns up in preserved-thinking discussions because tools are part of what gets checked. On models such as Claude Fable 5.1 and Claude Mythos 5.2, a thinking block's `signature` records the set of `tools`, and a tool list that grows when a plugin connects counts as an edit. For `tool_addition` and `tool_removal`, look instead at the Claude API's mid-conversation system messages and tool changes feature.